**We're replacing our homemade request code with the Python SDK. Should we keep our lookup table of beta headers for dreams, sessions and memory?**

You can retire it. For Claude Managed Agents, the SDK attaches the correct beta header call by call: `dreaming-2026-04-21` for dreams (research preview), `managed-agents-2026-04-01` for sessions, and `agent-memory-2026-07-22` for memory stores. A dream is the asynchronous job that rebuilds a memory store from past transcripts. Neither Python call below names a header, although the two need different ones:

```python
dream = client.beta.dreams.retrieve(dream.id)

session = client.beta.sessions.create(
    agent=agent_id,
    environment_id=environment_id,
    resources=[
        {"type": "memory_store", "memory_store_id": output_store_id},
    ],
)
```

The table is still useful for any requests that you continue to send without the SDK.